**Writing a report that buckets our Claude API keys by workspace. On `2026-10-21`, which field do I group on, and are there edge cases?**

Group on `scope.workspace_id`. Claude API version `2026-10-21` removed `workspace_id` from the API keys that the Admin API returns, and `scope.workspace_id` now holds the ID of the key's workspace.

Two cases deserve attention. A key in the default workspace has a `scope.workspace_id` like any other workspace key, holding the default workspace's ID, so it falls into a normal bucket. A key scoped to the organization has no `scope.workspace_id` at all. Your report needs to handle that absence and give those keys a separate organization-level bucket.